Once a streamed tool input proves to be JSON the Claude TypeScript SDK cannot parse, the loop over the beta tool runner rejects. Sending Claude an `is_error` tool result won't work, since such a result answers a `tool_use_id` and the unfinished `tool_use` block left none. The turn is re-issued instead. API errors get rethrown, and consecutive failures are limited so that retries end. A consumed runner can't be iterated again, so the replacement is created from `runner.params`.

```typescript
// catch block of a retry loop; attempt resets to 0 after each completed turn
catch (err) {
  if (err instanceof Anthropic.APIError || attempt >= 2) {
    throw err;
  }
  runner = client.beta.messages.toolRunner({ ...runner.params });
}
```